**Our Agentforce agent is already live and I'd love to see how it's really behaving, plus keep on top of health alerts. Is there a skill in Agentforce ADLC for that?**

The skill to look at is `agentforce-observe`, part of the Agentforce ADLC plugin in the Claude marketplace. It analyzes the behavior of production Agentforce agents using session traces and Data Cloud. It also manages alerts from Agent Health Monitoring, abbreviated AHM, so both of your needs sit in one skill. Among its listed triggers is a user querying STDM session data or Data Cloud trace records, and a question about those records is meant to bring this skill into play.